A sprint board at an aquarium-maintenance booking company has a ticket titled "verify every certificate extension by hand." The team is connecting an internal MCP server to Claude Platform through MCP tunnels, a research preview feature, and it runs no certificate authority.

That ticket can be closed if the team uses the setup component, the `setup` binary shipped inside the `mcp-proxy` image. The certificates it generates comply with the tunnel's requirements automatically, so checking extensions, key sizes and signatures adds nothing. Its `setup init` subcommand generates a CA and a server certificate and registers the CA. On Compose it is run like this:

```
docker compose run --rm setup init
```

The certificate requirements apply in one case only: when certificates are issued through the team's own PKI (public key infrastructure). Should the company later switch to in-house issuance, the ticket becomes real work.